**I assumed the OCSF mapping for Compliance API Security posture activities works on any schema version. Our validator runs a newer one. Is that fine?**

Check before you rely on it. The mapping from Security posture activities to the Open Cybersecurity Schema Framework (OCSF) is written for OCSF 1.6.0, and validating against a different version means comparing each mapped attribute with that version's definitions.

Two known differences show why. In OCSF 1.7.0, `metadata.uid` identifies the OCSF event itself, and the identifier from the originating system belongs in `metadata.original_event_uid`. The 1.6.0 mapping puts the activity's `id` in `metadata.uid`, so that row needs review. OCSF 1.9.0 deprecates `actor.app_name`, which the 1.6.0 mapping uses for a system actor's `actor.service`, in favor of `actor.application`. These are examples, so review the remaining attributes as well.